Keep the token file fresher than the Anthropic SDK's refresh schedule and `jti_reused` errors from unrotated tokens go away. In Workload Identity Federation for the Claude API, that means replacing the identity JWT in `ANTHROPIC_IDENTITY_TOKEN_FILE` well before the minted Anthropic access token's lifetime runs out. When the token source cannot rotate at that pace, one last-resort option remains, and its cost is that all rules on the issuer lose replay protection. That option is disabling `check_jti` for the federation issuer.